**Catching every event of a new Managed Agents thread**

Listing a workflow run thread's events the moment it's announced can return nothing in Claude Managed Agents (beta), since its first event is written after `session.thread_created`. Connecting to the thread's stream later won't recover what was missed, as streams carry no replay of the past. The safe method has the stream open before the list request is made, so history comes from the list and new activity from the stream. Some events may appear in both, so drop any streamed one that matches a listed event by `id`.